**Q: I set outlook_send_mail to Always allow back in October 2026, but our Team plan members still can't pick Always allow. Bug?**

That's expected. On Team and Enterprise plans, `outlook_send_mail` is one of 11 Microsoft 365 connector tools for which users are limited from choosing Always allow, the setting that lets Claude act without asking first. An admin's Always allow saved before November 9, 2026 doesn't end that limit until an admin saves it again.

Also check how many Microsoft 365 connectors your organization has. With more than one, the tool must be saved as Always allow on each connector. In organizations that have enabled HIPAA, setting Always allow doesn't end the limit.